# Worked Example: Showing a Participant's Video with the Canvas API

A developer using the Zoom Video SDK for Windows wants a participant's video in an application window. The SDK has two rendering approaches, and the video-sdk/windows skill in the partner-built Zoom plugin for Claude (anthropics/knowledge-work-plugins) recommends the Canvas API for most use cases. With it, the SDK draws straight into the application's HWND, its window handle, and no YUV conversion is needed.

```cpp
IZoomVideoSDKCanvas* canvas = user->GetVideoCanvas();
if (canvas) {
    ZoomVideoSDKErrors ret = canvas->subscribeWithView(
        hwnd,
        ZoomVideoSDKVideoAspect_PanAndScan,
        ZoomVideoSDKResolution_Auto
    );
    if (ret == ZoomVideoSDKErrors_Success) {
        // SDK is now rendering directly to your window!
    }
}

// Unsubscribe when done
canvas->unSubscribeWithView(hwnd);
```

The first argument is the target window. The second sets the aspect mode, and `ZoomVideoSDKVideoAspect_PanAndScan` crops smartly to fill the window. Had the developer wanted the full video with black bars, `ZoomVideoSDKVideoAspect_LetterBox` would apply. `ZoomVideoSDKVideoAspect_Original` gives letterbox or pillarbox output without cropping, and `ZoomVideoSDKVideoAspect_FullFilled` fills the window but may crop edges.

The third argument, `ZoomVideoSDKResolution_Auto`, leaves the resolution to the SDK and is the skill's recommended value. Fixed alternatives are `ZoomVideoSDKResolution_90P`, `_180P`, `_360P` (a good balance), `_720P` (HD quality) and `_1080P`.

A self preview works identically, starting from `myself->GetVideoCanvas()`, as does the video of any remote user. The skill credits the Canvas API with hardware-accelerated rendering, no artifacts, simple code, better performance, automatic scaling when the window is resized and built-in aspect ratio handling.